**Q: I'm new to in-house product work and expected a legal tool to produce a careful memo. Why is the `is-this-a-problem` skill so brief?**

Brevity is the design. The skill, part of the product-legal plugin in Anthropic's anthropics/claude-for-legal repository, starts from the view that most "quick legal question" Slack messages are one of three things. Some are not a problem, and the job is to say so fast. Others are a real issue that needs a real look, and those get routed. A third kind looks fine but has a trap, which has to be caught. The skill aims to sort a question among these in under a minute, using the company's risk calibration table. Its instructions state the goal as speed: "The PM asked at 4:47pm. They want an answer, not a memo."